**Q: I inherited a workbook full of #REF! errors and at least one circular reference. Can Claude in Excel fix that sort of mess, or does it only write new formulas?**

Debugging is covered. Claude in Excel, part of the Claude add-in for Microsoft 365, can debug `#REF!` errors and circular references as well as write formulas. It also analyzes data, builds a sheet from a template, and runs scenario tests without breaking the model, which is useful once your inherited workbook is repaired and you want to try different cases. Claude can cite back to specific cells too, so you can go to the exact spot in the workbook it is referring to.